Beekeepers in a cooperative log hive inspections however they like: Markdown notes, comma-separated scale readings, the odd Excel workbook or Word report. The developer of their advice tool has been printing everything to PDF before sending it to Claude.

Only some of that conversion is needed on the Claude API. Plain text files such as .txt, .csv or .md can be used directly in `document` content blocks. Upload them to the Files API with MIME type `text/plain`, then reference them by `file_id`. In Python:

```python
client = anthropic.Anthropic()
with open("hive_weights.csv", "rb") as f:
    file_upload = client.files.upload(file=("hive_weights.csv", f, "text/plain"))
```

Binary formats such as .xlsx or .docx are not supported in document blocks. The workbooks and Word reports still have to be converted to text or PDF first, while the notes and readings can skip that step.